**Q: How does clinical-note-extract attach codes to extracted terms, and what if I don't have the right connector?**

This is handled by a field check of kind `terminology`, whose `via` parameter identifies which connector does the lookup. During validation, the skill in anthropics/healthcare dedupes the `(check.via, value)` pairs across all records and looks each one up through whatever connector answers to that `via`. It then attaches `{code, code_status, display}` to the field. When no connector exists for a given `via`, the field is marked `code_status: "unvalidated"` and the gap is named in the report. A missing connector does not block extraction.